**I chose "Download your data" while closing my personal Claude account, but no file downloaded. When do I get it? I was planning to grab it next week.**

The copy arrives as a link by email, and next week is too late. In the "Start fresh" flow, which Claude Team and Enterprise members use to close a personal account without moving work, Anthropic emails the download link after the personal account closes. The link expires after 24 hours and may work only once, so download the file right away. It holds your chats, projects, and memory but not the original files you uploaded. If the link has expired or won't open, contact Support.